Three phases made up monday.com's rebuild into an agent-first product, and the opening one focused on embedding AI capabilities into the platform the company already had. According to claude.com's August 20, 2026 account, this phase peaked in May 2025, when the company spent four weeks shipping AI features or products company-wide, an internal push it called "AI month."